# Onboarding memo: naming Claude models in our Amazon Bedrock code

Welcome to the team. Amazon Bedrock has two endpoints for Claude, `bedrock-runtime` and `bedrock-mantle`, and three naming points trip up most newcomers.

**First, the base model ID.** For the dateless Claude models, meaning the 4.6 generation and later, Bedrock puts `anthropic.` in front of the name:

```text
anthropic.claude-{name}-{major}[-{minor}]
```

That produces `anthropic.claude-opus-4-7`, `anthropic.claude-opus-5` and `anthropic.claude-sonnet-5`. The last two have no minor segment because they are major-version releases. Watch for Claude Opus 4.6, which still ends in `-v1`: `anthropic.claude-opus-4-6-v1`.

**Second, what `bedrock-runtime` expects.** On that endpoint you pass an inference profile ID, which is the base model ID with a prefix such as `us.` or `global.` placed ahead of it. Here is one:

```text
global.anthropic.claude-opus-5-5
```

Prefixes are listed per model, so look up the ones for your model in the API model IDs table for Claude on Amazon Bedrock (`bedrock-runtime`) before you pick one.

**Third, older models are named differently on the two endpoints.** For Claude models released before the 4.6 generation, `bedrock-runtime` uses an ID that includes the snapshot date, for example `anthropic.claude-haiku-4-5-20251001-v1:0`, again called with an inference profile prefix. `bedrock-mantle` lists the same models under an ID without the date, a convention it shares with Claude Platform on AWS and Microsoft Foundry. When you move a pre-4.6 workload from one endpoint to the other, take the ID from the target platform's model table instead of copying the old string across.